When a board or a committee has to approve something by unanimous written consent, the draft needs to follow the company's house format, and a prior consent is the starting point. Drafting from a precedent search of the consents repository, covering several resolutions in one consent, flagging director conflicts, accounting for state-law notice requirements, tracking signatories and warning about scope on major one-off actions are the jobs of the `/written-consent` skill. That skill ships in the corporate-legal (Corporate Counsel) plugin of Anthropic's anthropics/claude-for-legal repository on GitHub.